Joining or starting a meeting from a Zoom Meeting SDK Web integration depends on several credentials being in place. The app needs its Meeting SDK Client ID and Secret, a backend has to generate the Meeting SDK signature/JWT, and the meeting is identified by `meetingNumber` and password. Flows in which a host starts the meeting also use a credential called a ZAK when needed. The Zoom plugin for Claude sets out this list in its Meeting SDK Web runbook under "Confirm Required Credentials".